Five teams at a museum audio-guide company build on Claude, and the engineering lead wants none of their apps pulling in live web pages. So far she has enforced this by reading pull requests, which catches only the code she happens to see.

A single organization setting covers every team. As of October 20, 2026, organization admins could turn off web fetch for their whole organization on the **Capabilities** page of the Claude Console, at platform.claude.com/settings/capabilities.

The lead should look for existing uses before an admin flips the switch. With web fetch off, a Messages API request that includes the web fetch tool fails with a 400 error, so any app that still sends the tool needs it removed from its requests. Claude Managed Agents sessions react differently: there, `web_fetch` calls return an error result to the agent.